**Q: prompts all refused since my company moved to in-app cloud sign-in. even `claude -p`. fix?**

Sign in with your organization's in-app sign-in. When an admin sets up in-app Google, Workforce Identity, or Entra ID sign-in in the Enterprise Admin Console, and your Claude Code version has that sign-in, Claude Code refuses every prompt until you complete it. `claude -p` gets the same refusal.

Inside Claude Code in the terminal, run:

```
/login
```

If you use Claude Code in VS Code, open a terminal and run this instead:

```
claude auth login --organization-gateway
```

Being signed in to your organization with your Claude account isn't enough. The cloud provider sign-in is a separate, second step.